**Q: My Claude API agent clearly obeys our plan-file rule, so I can assume it obeys the rest of the scaffold too, yes?**

No. Engagement has to be counted per instruction, and mixed results are the expected outcome. One measured case had exactly this split: a plan-file instruction was engaged in 17 of 20 runs, while a forced-reasoning ritual counted zero everywhere. Evidence about one rule therefore says little about its neighbors. Count each rule's demanded artifact in your existing transcripts, subtract the marker's occurrences in the prompt text, and sort the rules by the result. The ones near zero are dead weight that is nearly free while cached. Those figures describe one case, so build the counts for your own model and prompt.